# The Claude Fable and Claude Mythos family: where its reasoning can travel

Claude's reasoning from earlier turns is carried in thinking blocks, which an application resends with the conversation. Blocks written by Claude Fable and Claude Mythos models have few readers, and the pattern can be learned in four parts.

**Inside the family.** Fable and Mythos models that share a version number read one another's blocks. Later versions read earlier ones, so 5.2 reads 5.1 and 5, and 5.1 reads 5. Stepping down from 5.2 to 5.1, or from either of those to 5, drops the reasoning.

**The single exit.** Claude Opus 5.6 reads blocks from Fable 5.2 and Mythos 5.2. It doesn't read Fable 5.1, Mythos 5.1, Fable 5, or Mythos 5. The exit is also one-way: Fable 5.2 and Mythos 5.2 can't use Opus 5.6's blocks, which no model besides Opus 5.6 reads.

**Closed destinations.** Claude Opus 5.5, Claude Sonnet 5.6, Claude Sonnet 5.5, and Claude Haiku 5.5 read nothing from Fable or Mythos 5.2, 5.1, or 5. Claude Opus 5 can't read Fable 5 or Mythos 5 either, although those two read Opus 5's blocks.

**The preview model.** Reasoning from Claude Mythos Preview survives only a move to Fable 5 or Mythos 5. Newer family members such as Fable 5.1 and Fable 5.2 don't read it.

An unreadable block doesn't fail the request. The API drops it for that request without billing it, and the new model answers without that reasoning. The stored messages aren't changed, so the original model reads its blocks again after a switch back.